**When a Claude Approvals classifier runs, and who pays**

A classifier in Claude Approvals answers a question about a pull request, and Approvals is what runs it. One example of a trigger is a pull request that opens ready for review and changes a file matched by the rule that names the classifier. Runs have a cost: each one that calls a model is billed to the organization's usage credits. Claude Approvals is in public beta for organizations on Team and Enterprise plans.